**Scope of `thinking` in advisor tool requests**

`thinking` has a limited reach when a Claude API request lists the advisor tool in `tools`. The setting applies to the executor only. A value such as `{"type": "adaptive"}` in that request configures how the executor thinks, and it is not applied to the advisor.